**Q: `url_not_in_prior_context`. What is it, how do I clear it?**

It is an error result that the Claude Managed Agents `web_fetch` tool returns to the agent. Since October 7, 2026, it has meant that the requested URL had not yet appeared anywhere in the session that qualifies, such as user message text, a `web_search` result, or a page fetched earlier.

To clear it, send the URL in the text of a `user.message` event. Moving the link into the system prompt or an attached document won't help, and neither will having `bash`, `read`, or an MCP tool print it, because a URL seen only in those places doesn't count.